**Q: I'm guessing that if I ask the wage-hour-qa skill for a back-pay number and leave out some details, it's supposed to stop and question me first. Is that right?**

That's right. In the employment-legal plugin of Anthropic's claude-for-legal repository, the skill tells Claude to ask before computing a back-pay calculation if any of four inputs is missing: the bonus breakdown, whether straight time was paid for the overtime hours, the willfulness posture, or the state jurisdiction. Each one can change the result. Bonuses affect the regular rate, straight-time payment decides between a 0.5× and a 1.5× multiplier, willfulness sets a 2-year or 3-year lookback, and state law may compound or replace the federal rule. In the skill's words, "A confident wrong number is the worst output this skill can produce."